**Q: Calls, emails, meetings: how does crm-autopilot record each in Salesforce?**

The `crm-autopilot` skill in Anthropic's small-business plugin logs calls and emails as `Task` records and meetings as `Event` records.

A call gets `Subject`, `Description` (the summary, never the transcript), `ActivityDate` (the real date), `Status` = Completed, `TaskSubtype` = Call, `WhoId` for the contact or lead, and `WhatId` for the opportunity. An email uses the same fields with `TaskSubtype` = Email.

For a meeting, the `Event` carries `Subject`, `Description`, `WhoId` and `WhatId`, along with `StartDateTime` and `EndDateTime` set to the real times.